**I figured the ShipBob connector's product side was just a single product lookup. Is there more to it?**

There is more than one. The ShipBob connector for Claude lists seven product tools, all starting with the `products-` prefix:

```
products-get-product
products-get-product-by-productid
products-get-variants-by-productid
products-get-taxonomy
products-get-taxonomy-by-id
products-get-packaging-requirement
products-get-parent-by-id
```

Two of them are named for products directly: `products-get-product` and `products-get-product-by-productid`. Taxonomy also appears twice, as `products-get-taxonomy` and `products-get-taxonomy-by-id`. The remaining three are `products-get-variants-by-productid` for variants, `products-get-packaging-requirement` for packaging requirements, and `products-get-parent-by-id`. Products are one of the four kinds of data, alongside orders, inventory and shipments, that the ShipBob connector opens to Claude.